**Late results in a `user` message aren't user approval**

A late result, in async tools on the Claude Messages API, is a `tool_result` block sent for a call that was earlier answered with `status: "running"`. After Claude ends its turn, the application can send a `user` message that contains only late results. The user didn't write that message. The application therefore shouldn't count it as approval of a risky call, such as a deploy, refund, or payment, in Claude's next response.